**A `success` result does not prove that `/compact` compacted anything**

Suppose you continue a Claude Agent SDK session, send `/compact` to summarize its history, and receive a `success` result but no `compact_boundary` system message. That combination means the session had messages yet nothing that could be summarized. No error is reported in this case, so look at the result text, which states the reason. For a session holding only a prompt with no reply from Claude so far, the text reads `Not enough messages to compact.`